# Pull request: stop filtering assistant content in the Python client

**Summary.** Our chat helper saved only text blocks. With the beta advisor tool, where the executor (`claude-sonnet-5`) consults an advisor (`claude-opus-5-6`) during a Messages API request, the full assistant content has to go back in later requests. This change stores it whole.

```python
client = anthropic.Anthropic()
tools = [{"type": "advisor_20260301", "name": "advisor", "model": "claude-opus-5-6"}]
messages = [{"role": "user", "content": "Build a concurrent worker pool in Go with graceful shutdown. Keep it brief."}]

response = client.beta.messages.create(
    model="claude-sonnet-5", max_tokens=16000,
    betas=["advisor-tool-2026-03-01"], tools=tools, messages=messages,
)

messages.append({"role": "assistant", "content": response.content})
messages.append({"role": "user", "content": "Now add a max-in-flight limit of 10."})

response = client.beta.messages.create(
    model="claude-sonnet-5", max_tokens=16000,
    betas=["advisor-tool-2026-03-01"], tools=tools, messages=messages,
)
```

**Why the blocks stay untouched.** `advisor_tool_result` blocks must be round-tripped verbatim. From `claude-opus-5-6`, the newest Opus model, the block contains the encrypted `advisor_redacted_result` variant. We cannot read it, but on the next request the server decrypts it and renders the advice into the executor's prompt. The mechanics match for every advisor model, so the save path has no model-specific branch.

**What reviewers should know.** A returned response does not prove that advice arrived. A failed advisor call leaves the request successful and puts `advisor_tool_result_error` with an `error_code` in the result block's `content`, and the executor proceeds without further advice.

**Not covered by the snippet.** If the first response ends with `stop_reason: "pause_turn"` and an advisor call has not run yet, the assistant message is appended with its `server_tool_use` block intact and the request is sent again. No user message or `tool_result` block is needed. The new response runs the call and continues the turn, and a second pause is handled the same way.